**Q: We have several hundred internal tools. I assumed I'd need to write my own router to decide which ones Claude sees. Is there something built in?**

The Claude API has the tool search tool for this situation. It lets Claude dynamically discover tools and load them on demand from a large tool catalog, which is the job your router would have done. Anthropic launched the tool search tool in beta on November 24, 2025, and on February 17, 2026 it stopped requiring a beta header. Keep it distinct from the web search tool: tool search looks through your catalog of tools, not the web.